A conversational script for a user-generated content (UGC) video ad can be planned or drafted with a skill from the Claude marketplace plugin UGC Video Ads Skills - Automations.app. The listing says that it draws on a product brief that is supplied to it, along with an authentic creator voice, timed beats, evidence and a clear call to action (CTA). Its name is `ugc-creator-script`.